Audience work, creative work and ad creation on TikTok each have named tools in a plugin that connects Claude to the TikTok Ads platform:

```
smart_plus_ad_create
creative_portfolio_list_get
file_image_ad_search
file_music_get
dmp_custom_audience_list_get
dmp_saved_audience_list_get
```

The first is the ad creation tool, the next three are creative tools, and the two that begin with `dmp_` are audience tools. They appear on the Claude marketplace listing for the TikTok for Business plugin.